In Anthropic's Access Transparency transparency log (beta), RFC 9162 is the reference for three algorithms: the Merkle tree, the inclusion proof and the consistency proof. The Merkle tree hash lets one signed checkpoint commit to every entry so far. An inclusion proof reproduces the signed root hash for a given event, showing that the event is in the log. A consistency proof shows that the current log still extends an earlier checkpoint. The RFC is published at https://www.rfc-editor.org/rfc/rfc9162.